**Can I list only paused Managed Agents deployments? And would `status=archived` get me the archived ones?**

The first works and the second doesn't. On the Claude API's `GET /v1/deployments` endpoint (Managed Agents beta), the optional `status` query parameter filters by one of two values, `active` or `paused`. When you omit it, deployments in both states are returned.

```bash
curl "https://api.anthropic.com/v1/deployments?status=paused" \
    -H 'anthropic-version: 2026-10-21' \
    -H 'anthropic-beta: managed-agents-2026-04-01' \
    -H "Authorization: Bearer $ANTHROPIC_API_KEY"
```

Archived deployments are handled by a separate boolean parameter, `include_archived`. The two parameters cannot be combined, so each request uses either `status` or `include_archived`, never both.